**Moving a skill out of `skills/` does not exempt it**

Placing a skill in a custom folder and listing that path under `skills` in `.claude-plugin/plugin.json` leaves every check in force when a Claude Enterprise organization uploads the plugin through the Plugins API. The skill still cannot reuse the name of another skill. Its frontmatter still has to parse as YAML and supply both `name` and `description`, with no XML tag like `<example>` in either one. The file being checked is the skill's `SKILL.md`.